To refresh every formula on every sheet of a workbook and learn exactly where errors such as `#REF!` or `#DIV/0!` sit, on either Linux or macOS, the excel-demo agent in anthropics/claude-agent-sdk-demos relies on one script. The LibreOffice macro that it depends on gets configured automatically the first time it runs. Its error scan covers all cells, and it reports the locations and counts of what it finds in JSON. That script is `recalc.py`, which belongs to the demo's xlsx skill.